Parent-directory segments (`..`), absolute paths and symlinks can each take a write outside the project, and none is caught by schema validation alone. A file `path` arriving in a Claude API tool input is model output and has to be treated as untrusted. Python code resolves it against the project root first and refuses the write if the result lies elsewhere, a test made with `target.is_relative_to(ROOT)`.

```python
ROOT = Path.cwd().resolve()  # from pathlib import Path
target = (ROOT / args["path"]).resolve()
if not target.is_relative_to(ROOT):
    ...  # escapes the project root
```